**Tenant-level Compliance API keys**

Tenant-level Compliance API keys were added in Claude for Government release 2026.09.11.1. Tenant administrators could create, list, and revoke them on the tenant portal's **Compliance API keys** page under Settings. A tenant-level key returns the events of every organization in the tenant together with tenant-level activity. Release 2026.12.16.1 later renamed that page **Admin API keys** where tenant usage keys, a beta feature, are available.